# The confluence-api Skill and How Confluence Cloud Requests Are Addressed

Anthropic's claude-tag-plugins repository on GitHub holds plugins that connect @claude to SaaS services, one plugin per service. Its confluence plugin includes a skill named confluence-api, and that skill's reference file, `references/api.md`, documents the endpoints of the Confluence Cloud REST API. The file covers pages, body formats, spaces, blog posts, comments, attachments, labels, versions, content properties, CQL search, content conversion, storage format macros, users and groups, and space permissions.

Every request in that reference starts from one base address, written `${CONFLUENCE_BASE}`. It is the `/wiki` root of a site, for example `https://your-domain.atlassian.net/wiki`. Requests carry these headers:

```
Authorization: Basic <base64(email:api_token)>
Accept: application/json
Content-Type: application/json
```

The first header is Basic authentication built from an email address and an API token, and `curl -u` handles it. The third is sent on any request that has a body.

Two API generations sit below the base address. Version 2 lives under `/api/v2/`. Version 1 lives under `/rest/api/` and covers legacy endpoints along with CQL search.

Version 2 identifies a space by a numeric ID, not by its string key. A caller who knows only the key finds the ID through the space list endpoint, shown here with the example key ENG:

```
curl -u "email:api_token" -H "Accept: application/json" \
  "${CONFLUENCE_BASE}/api/v2/spaces?keys=ENG"
```

The same endpoint can also be filtered by `ids`, `type` (`global` or `personal`), `status` (`current` or `archived`) and `labels`.